**Custom roles** is the member access level that Claude Enterprise requires before a custom role can apply to someone, and that includes the automatic **Smart Reports delegates** role. A person who isn't on this level appears greyed out when an attempt is made to add them in smart reports **Manage access**. The access level is changed in **Organization settings > Members**, or in the identity provider if the identity provider sets access levels.